**How do I make Claude stop using a custom tool after it has been called asynchronously? Deleting it isn't allowed, apparently.**

Correct: on the Claude Messages API, a tool with an async call (one answered with `status: "running"`) must stay defined in all later requests of the conversation, or you get a 400 error. Keep the definition and withdraw the tool with a `tool_removal` block. That block belongs to mid-conversation tool changes, which are in beta.

On a model without mid-conversation tool changes, answer any further call to the tool with a `failed` result saying that the tool is gone:

```json
{
  "type": "tool_result",
  "tool_use_id": "toolu_03",
  "content": "The run_tests tool is no longer available.",
  "status": "failed"
}
```

A `failed` result needs non-empty text `content` and can't also carry `is_error`.